**Q: How do I create a memory store for Managed Agents? I'd like both the CLI and the Console way if there are two.**

There are two. A memory store is a persistent store that an agent reads and writes across sessions. With the preview `ant` CLI, create one using `ant beta:memory-stores create` with `--name`, `--description` and `--format json`. The Code with Claude 2026 workshop "Agents that remember" names its example store "cwc-memory" and captures the ID:

```bash
MEM=$(ant beta:memory-stores create --name "cwc-memory" \
  --description "My CwC attendance and resources" --format json | jq -r .id)
echo "MEM=$MEM"
```

In the Console, go to `https://platform.claude.com/workspaces/<workspace>/memory-stores`, press **New Memory Store**, and fill in a name and a description.